The Vani by Zoho plugin for Claude lists a set of tools for creating visual and structured content in Vani. Six of them are creation tools: `createFlowchart`, `createMindmap`, `createKanban`, `createTable`, `createStack` and `createConnection`. Two further tools on the list, `applyTextStyle` and `batchUpdateData`, do not carry the `create` prefix. All eight names appear under the Tools heading of the plugin's Claude marketplace listing.